Enterprise Managed Auth guidance for Claude connectors covers naming and documentation when a connector accepts identity provider-issued assertions, meaning JWTs signed by a customer's identity provider. Provider names should stay out of the connector's setting names and error messages. In the setup documentation, the general steps go first, followed by a short section for each provider. The feature is available on Team and Enterprise plans, and these assertions work with Okta today.